**Short agent replies work through our gateway, but long ones sometimes die. Where should I look first?**

Check how the gateway treats streaming. A model gateway that serves a self-hosted Claude Managed Agents server has to pass on streamed replies as they arrive. If it doesn't, long replies can fail, which fits what you're seeing.

The fix is on the gateway's side: have it relay each streamed reply to the server as the reply comes in, without holding it back until the end. For a new setup, streaming is one of three behaviors to configure before you restart your servers. The other two are forwarding `anthropic-beta` and `thinking.block_binding` in Claude API requests, and staying within the limit on added `cache_control` breakpoints.